`AWS_ACCESS_KEY_ID`, `AWS_SECRET_ACCESS_KEY` and `AWS_SESSION_TOKEN` belong to the AWS credential chain of an Anthropic SDK client for Claude in Amazon Bedrock (the `bedrock-mantle` endpoint). That chain ranks last among the client's credential sources. The order is:

1. Credentials passed when the client is created.
2. The `AWS_BEARER_TOKEN_BEDROCK` environment variable, which holds a bearer token (an Amazon Bedrock API key, used instead of signing requests).
3. The AWS credential chain.

So when nothing is passed in code and both kinds of variable are set, the bearer token is what the client uses.